**Q: Writing a chat front end for Claude Managed Agents. Can the user type a new message while a tool approval is still on screen?**

Usually your app should hold that message. In Managed Agents (beta), a session that is `idle` with `requires_action` has a tool call waiting on your client, and a `user.message` sent in that state returns 400. Answer the waiting calls first, by responding to the confirmation or sending the custom tool's result, and then send the user's text.

Async tools are the exception: with them, the `user.message` is usually accepted. Since "usually" isn't a guarantee, keep handling the 400 in that case as well.